A fund administrator requests a newly listed export, and its category label doesn't match any of the ones Claude has a mapping for. Which call should start it?

In TRES Finance, each report has an `entitiesType` that normally decides which GraphQL query triggers it. When that value is new or unclear, the tres-report-create skill in the TRES Finance plugin for Claude Code falls back on defaults based on what the report covers:

- `transaction` for transaction, ledger or cost-basis reports
- `organizationBalance` for balances or assets
- `internalAccount` for accounts or metadata

If the administrator's report concerns cost basis, Claude starts with `transaction`. The skill then has Claude run `introspect` on the chosen query to read its exact argument names and types, and `validate_query` before executing anything.